`ToolUseBlock` and `ToolResultBlock` are the two content types that a todo tracker reads in the Python Agent SDK. A `ToolUseBlock` is a tool call, such as `TaskCreate` or `TaskUpdate`, and sits in `AssistantMessage.content`. A `ToolResultBlock` is the result of a call and sits in `UserMessage.content`, which the tracker confirms is a list before looping. The handlers below are the tracker's own methods, and task calls appear only in sessions with the task-tracking tools.

```python
if isinstance(message, AssistantMessage):
    for block in message.content:
        if isinstance(block, ToolUseBlock):
            self.handle_tool_use(block)
if isinstance(message, UserMessage) and isinstance(message.content, list):
    for block in message.content:
        if isinstance(block, ToolResultBlock):
            self.handle_tool_result(block, message.tool_use_result)
```